# Troubleshooting: `content` is null when listing memory versions on Google Cloud

**Symptom.** A call to the beta List Memory Versions endpoint on Google Cloud (Anthropic managed) returns 200, but every `memory_version` object, the record of one change to a memory, shows `"content": null`.

**The request is well formed.** This is the documented call, with the Google Cloud project and the workspace ID in the URL path and an application-default access token from `gcloud` as the bearer token:

```bash
curl https://claude.googleapis.com/v1/projects/$ANTHROPIC_GOOGLE_CLOUD_PROJECT/locations/global/workspaces/$ANTHROPIC_GOOGLE_CLOUD_WORKSPACE_ID/invoke/v1/memory_stores/$MEMORY_STORE_ID/memory_versions \
    -H 'anthropic-version: 2026-10-21' \
    -H 'anthropic-beta: agent-memory-2026-07-22' \
    -H "Authorization: Bearer $(gcloud auth application-default print-access-token)"
```

**Cause.** The call has no `view` parameter. That parameter decides whether `content` is included, and list operations default to `basic`, which returns `content` as `null`.

**Confirm it from the other fields.** Each version carries `id`, `type`, `created_at`, `memory_id`, `memory_store_id`, `operation`, `content`, `content_sha256`, `content_size_bytes`, `created_by`, `path`, `redacted_at` and `redacted_by`. A few of them separate the possible reasons:

- When `content_sha256`, `content_size_bytes` and `path` (such as `/preferences/formatting.md`) all have values, the version is neither redacted nor deleted, and the `basic` view is the only reason the text is absent.
- When `operation` is `deleted`, the content, size and hash are `null` in any view.
- When `redacted_at` is set, the content, size, hash and path are all `null` in any view.

**Fix.** Append `?view=full` to the URL and put the URL in quotes. With `full`, a page holds at most 20 versions. Deleted and redacted versions still return `null` for `content`.